**New to this: if I give Claude a JSON schema, can I feed whatever comes back directly into my parser?**

Look at the stop reason first. The stop reason is the part of a Claude API response that tells you why the response ended. Structured outputs (`output_config.format`) make the response follow your schema, but two things can end it early: a refusal, or reaching the token limit. A response that ends early may not contain the complete JSON that your code expects, so make the check before parsing.

The rule also covers streaming. When you stream structured outputs, the stop reason is in the `message_delta` event, and you should check it there before you use the output.